For a film-festival submission agent, a developer has scribbled two rules: something must approve each file before it's attached to an entry form, and something must decide whether Claude learns where a saved rulebook ended up. The browser lives in a different container from her code.

Both rules belong to one object in the beta browser toolset of Claude's Python and TypeScript SDKs: a `BetaFilePolicy`. It vets the paths and document IDs of every upload, and it determines whether Claude sees a download's path.

Her browser shares no filesystem with the SDK's process, which makes it remote. The shipped path checks don't protect a remote browser, so uploads need a `BetaFilePolicy` of the driver's own that checks paths where the browser runs. For the rulebooks, the remote browser should refuse downloads unless its own host has the confined download setup.